**Onboarding letter template: for a customer who keeps their own bucket under EFS**

A platform on Claude Platform can adapt this letter for a company that receives Enterprise Frontier Safeguards (EFS) through it and holds its own bucket or key.

> **Safety Cases.** Because you hold your bucket, you review your own Safety Cases, and we are unable to respond to them. For customers whose bucket we hold, our team does the review. Bring questions about Safety Cases to us: we remain your contact, and the Enterprise Frontier Safeguards FAQ doesn't cover a company that gets EFS through a platform like ours.
>
> **Failure notices.** If a key is revoked or disabled, or a bucket fails its daily check, Anthropic usually emails our organization and not yours. We will tell you when the key or bucket is one you hold, and you make the fix in your cloud account.
>
> **What we ask of you.** Please check that new objects keep arriving in your bucket. We don't treat the email as our only warning, and your check is a second one. Recovery follows the same process as for any failed key or failed bucket.
>
> **Access Transparency.** On Claude Platform, no Access Transparency record currently exists for safety data in a bucket. Your Sealed Safety Data therefore has none.

**Notes for the sender**

Name an owner for the mailbox that receives Anthropic's emails, since the letter promises to relay them. On Claude Platform you can also subscribe to encryption key events and customer-owned storage events, which gives your team another route to learn of a failure. Keep the word "currently" in the Access Transparency paragraph, because it describes the present state of the platform.